**Scoring whether Claude's output is valid JSON**

To find out whether a response from Claude is valid JSON, a Python code grader can attempt to load it with the built-in `json` module. If `json.loads(text.strip())` completes, the response earns 10 points. If the call raises `json.JSONDecodeError`, it earns 0. In a prompt evaluation that uses code-based grading, this logic goes in a function named `validate_json`.

```python
import json

def validate_json(text):
    try:
        json.loads(text.strip())
        return 10
    except json.JSONDecodeError:
        return 0
```